Sessions, environments and vaults on Claude Models on Google Cloud (Anthropic managed) offer a choice between archiving and deleting, with one IAM permission for each action, for example `sessions.archive` and `sessions.delete`. Agents offer no such choice. An agent that is no longer wanted cannot be deleted and can only be archived by calling `POST /v1/agents/{agent_id}/archive`. The permission for that call is `agents.archive`, one of just five agent permissions alongside `agents.create`, `agents.get`, `agents.list` and `agents.update`.